Restricting Claude Code's file tools, MCP servers, and hooks, and not only its shell commands, means enclosing the entire Claude Code process, which your own container or VM does. If Docker is available and the goal is isolating the full development environment, choose a dev container for medium setup effort or a custom container for medium to high effort. When a full operating system should be isolated and high setup effort is acceptable, the Docker-free choice is a virtual machine.